**Q: My project folder was on Bypass permissions in Claude Desktop's Code, and after an update it started in its default mode. Isn't the mode saved once per folder?**

It is now saved per environment. Claude Desktop v3.6556.1 (2026-10-22) changed a folder's permission mode in Code to be saved separately for the local computer, each SSH host and each WSL distribution.

The change had two effects on earlier choices. Folders set to Bypass permissions start in their default mode until you pick Bypass permissions again and confirm. On SSH and WSL, earlier picks that were more permissive than the default no longer apply. To get Bypass permissions back, pick it again and confirm in the environment where you work.